Missing fields or stray layout in Claude's replies are a reason to make the prompt more exact about format. JSON, XML and custom templates are all ways to define precisely what the output should look like, and the aim is for Claude to follow each required formatting element. Among the prompting techniques for output consistency on Claude Platform, this one is called specifying the output format. Where a schema governs the JSON and gives enough flexibility, use structured outputs instead.